Suppose a service builds its own HTTP requests to the Claude API, with no Anthropic SDK involved, and its conversations are outgrowing the context window. Copying the deprecated `compaction_control` setting from a TypeScript or Ruby example will not help, since that setting configures logic living in the SDK `tool_runner` helpers and has no counterpart at the HTTP level. The same holds for cURL commands. What such a service needs is compaction performed on Anthropic's servers, the feature named server-side compaction.